After a merger, the head of communications at a regional bank has to write new identity rules, get them to every team, and bring two outside creative firms up to speed. Past experience tells him to plan in years, and his board wants it done this quarter.

Anthropic's case study on brand.ai reports much shorter timelines for both jobs. Brand.ai is a brand management platform built on Claude. According to the case study, it cut brand guideline creation and rollout from 24 months to just days. It also sped up agency onboarding, the process of getting an outside agency working within a brand's standards, from months to days. The case study describes the platform as turning years of painstaking agency work into an instant, AI-powered system and replacing static guidelines with dynamic brand engines. Neither result comes with an exact number of days.